**Q: My coworker has a button in the Claude Code VS Code extension that I can't find anywhere. Same editor. Why is mine missing?**

There are two things to check. The first is the extension's **New Look** setting. Find out whether the button or command you want needs **New Look**, or whether it changes with that setting. If you and your coworker have set it differently, that could be why your screens don't match.

The second is the extension version. Features and commands in the Claude Code VS Code extension have minimum versions, so an install older than the minimum won't have them. Open VS Code's Extensions view and update the extension there. These same two checks apply when the missing item is a command and not a button.